A tech lead at a game studio now hands the team's coding assistant large, loosely defined jobs instead of small fixes, and he wants to know where to look to keep those jobs affordable.

Anthropic read the Claude Code usage trends from March to September 2026 as developers aiming a harder-working, better-informed Claude at bigger, more open-ended tasks. In sessions like these, Anthropic said, the economic impact of context engineering, the work of deciding what context the model is given, is compounded, because Claude reads more tokens. Its advice in the article on Claude Opus 5.5 and context-heavy coding sessions has two parts. First, make sure all the context you provide is necessary. Second, make sure as much of that context as possible is read from cache. The tech lead can check the studio's long jobs against both points.